**The generated `tsconfig.json` for a Claude Code mod**

`tsconfig.json` in a mod's `.claude-plugin/types/` directory is generated by Claude Code and holds compiler options that fit a hooks module, the JavaScript or TypeScript entry file of a mod (v2.1.287 or later). When the mod has no `tsconfig.json` of its own, Claude Code also adds one at the mod's root, and that root file extends the generated one. Your editor can then type-check the mod with no further setup, and so can the compiler:

```bash
tsc -p ./first-mod
```